**Q: Our finance team keeps asking which department is running up the Claude bill. Did Anthropic ever add a way to label individual conversations with a billing code?**

Yes. On December 11, 2026, Anthropic announced a beta of tags on chats and sessions for Claude Enterprise. A user can put a tag on a chat, on a Claude Code session, or on a Cowork task, and the tag carries a cost code. Anthropic's example of such a code is CC-1042. Once work has been tagged, admins can see the spend for it broken out by tag. The feature was announced as a beta, and it is offered to eligible organizations on Claude Enterprise.